Automatic recovery lets the Inference hooks circuit breaker (Claude Enterprise) reset without an administrator, provided settings are unchanged since the trip. Beginning 3 minutes after the trip, Anthropic probes the organization's AI security server with a background test request, no more than about once per minute. No user request takes part. Any valid verdict, whether allow or deny, resets the breaker and enforcement resumes. If none comes back, the breaker remains tripped and the probing goes on.